Three members of a reading group attacked one problem by independent routes, and all three hit the same wall. The organizer is drafting a message to say the problem looks blocked, but she hesitates over whether the wall belongs to the problem itself.

Pattern 19, "Derived obstruction vs base obstruction", from the verifier patterns in Anthropic's math-olympiad plugin (claude-plugins-official repository), applies when the same obstruction kills 3 or more independent approaches. It says to compute the disputed property on the original object, before any reduction. She names the object that the obstruction is about, asks whether it is the starting object or something a reduction produced, and checks directly at the start.

The file's example is "det(Hessian) = 0, ruled surface, decoupling fails" for the phase log(2πm−θ). The base phase is nθ − t·log(n), whose Hessian has det = −1, so the obstruction lived in the proxy.